Management at a robotics lab keeps a short list of approved Claude models and wants requests outside that list refused outright. The developer assigned to it first considers exporting activity records and emailing whoever strayed.

An export through the Compliance API can't do this job, because that API acts only after the fact, when the model has already received the request. A Claude Enterprise organization that must stop a request first uses Inference hooks, and model allowlists are one supported use.

The developer builds an AI security server, an HTTPS service that Anthropic calls before inference. On `deny`, the request never reaches the model, and the user sees the server's `deny_reason` followed by a standing message from administrators. Verdicts are only allow or deny; prompts can't be rewritten or redacted. Claude Platform organizations, meaning API access through the Platform, are out of scope.